# Code Review: RAG Tools for a Claude ReAct Agent in LlamaIndex

A colleague submitted this Python draft for an agent that answers questions about Lyft's and Uber's 2021 10-K filings. `llm` is already `Anthropic(model="claude-opus-5-5")`, which is Claude Opus 5.5. The review measures the draft against the Claude Cookbook's "ReAct agent" notebook (March 2024).

```python
lyft_docs = SimpleDirectoryReader(input_files=["./data/10k/lyft_2021.pdf"]).load_data()
lyft_index = VectorStoreIndex.from_documents(lyft_docs)
lyft_engine = lyft_index.as_query_engine(similarity_top_k=3)
```

**Loading and indexing match.** Reader, index and engine with `similarity_top_k=3` are as in the notebook. Uber is missing, though. The notebook builds one index and one engine per filing, so repeat these lines for `./data/10k/uber_2021.pdf` to get `uber_engine`.

**No embedding model is configured.** Add this before indexing:

```python
from llama_index.embeddings.huggingface import HuggingFaceEmbedding
from llama_index.core import Settings

embed_model = HuggingFaceEmbedding(model_name="BAAI/bge-base-en-v1.5")
Settings.llm = llm
Settings.embed_model = embed_model
Settings.chunk_size = 512
```

**Dependencies need all three packages.** That import comes from `llama-index-embeddings-huggingface`, which is installed alongside `llama-index` and `llama-index-llms-anthropic`.

**The engines are not tools yet.** Wrap each in a `QueryEngineTool` whose `ToolMetadata` carries a name and description, then hand the list to the constructor that also accepts function tools.

```python
from llama_index.core.agent import ReActAgent
from llama_index.core.tools import QueryEngineTool, ToolMetadata

query_engine_tools = [
    QueryEngineTool(
        query_engine=lyft_engine,
        metadata=ToolMetadata(
            name="lyft_10k",
            description=(
                "Provides information about Lyft financials for year 2021. "
                "Use a detailed plain text question as input to the tool."
            ),
        ),
    ),
    QueryEngineTool(
        query_engine=uber_engine,
        metadata=ToolMetadata(
            name="uber_10k",
            description=(
                "Provides information about Uber financials for year 2021. "
                "Use a detailed plain text question as input to the tool."
            ),
        ),
    ),
]

agent = ReActAgent.from_tools(query_engine_tools, llm=llm, verbose=True)
```